# The DCF Command in Claude for Financial Services

Anthropic's GitHub repository anthropics/financial-services bundles skills, slash commands and data connectors into vertical plugins. The financial-analysis plugin contains a command file, `commands/dcf.md`, for discounted cash flow (DCF) valuation, a method that values a company by discounting its projected cash flows to the present. The file opens with this front matter:

```
---
description: Build a DCF valuation model with comps-informed terminal multiples
argument-hint: "[company name or ticker]"
---
```

The argument is a company name or ticker. When the user supplies neither, the command tells Claude to ask, "What company would you like to value?"

The stated goal is an institutional-quality DCF model whose valuation ranges are informed by comparable company analysis, or "comps": the study of similar public companies' metrics and trading multiples. The work proceeds in five steps: gather company information, run comparable company analysis, build the DCF model, cross-check the valuation, and deliver the output.

Steps two and three each rely on a separate skill, in a fixed order. Claude is told to load `skill: "comps-analysis"` first and build trading comps, and only then to load `skill: "dcf-model"` and construct the valuation. The DCF draws on peer figures, so the comps come before it.

The final step asks for three things. One is a comps analysis spreadsheet in .xlsx format listing peer trading multiples. Another is the DCF model, also .xlsx, holding Bear, Base and Bull scenarios, sensitivity tables such as WACC (weighted average cost of capital) against terminal growth, and a valuation summary showing implied upside or downside. The last is a written summary of the key valuation drivers, how the comps informed the analysis, and the risks and sensitivities to watch.